Last month Yuki, a customer success lead at a software company, had Claude make a short animated walkthrough of account setup. A new batch of customers starts Monday and she wants to reuse it. She has been scrolling through old conversations, trying to remember which one it was in, and has begun keeping a note of chat titles so this doesn't happen again.

The note is unnecessary. Her walkthrough was made with Claude Motion, which is in beta on Team and Enterprise plans, and each animation she creates with it is saved in the **Artifacts** tab. Motion animations are artifacts built from the Motion template, so that tab is the place to look.

Yuki goes to **Artifacts** and opens the walkthrough. From there she can click "Share" to share it, or click "Export" and choose MP4 for a download.